A solutions engineer spends half his week joining calls because account reps aren't yet comfortable with the newest product. He suggests more slide decks, then peer practice sessions, and wonders why neither seems enough. Anthropic's case study on Impel, an AI vendor to automotive dealers, describes the same situation. Before Impel built its Claude-based roleplay agent, reps needed 3 to 6 months, sometimes more, to get comfortable with a new product, and they pulled solutions engineers and sales leaders into conversations they could not yet carry. Small-group roleplay with colleagues felt inauthentic, and practicing on live dealers risked real relationships with an audience that includes dealership staff with 20-plus years of expertise. "People only really learn when they go and do the thing," said Britt DeJohn, Impel's SVP of Operations. Impel therefore built a simulated dealer for reps to practice with.